`emojiCompletionEnabled` is a Boolean Claude Code setting that controls two behaviors in the prompt input. While it is `true`, the default, Claude Code shows emoji suggestions when you type `:` plus a shortcode, and it replaces a completed shortcode such as `:heart:` with its emoji. A value of `false` turns off both. The key is allowed in any settings file: user, project, local, or managed.

```json
{
  "emojiCompletionEnabled": false
}
```